**Q: I'm a bit paranoid about typos. If I get the key path wrong when starting the MCP Inspector container, will it quietly save my tokens unencrypted?**

It won't. The MCP Inspector refuses to read or write its secrets file (`secrets.json`), rather than falling back to plaintext, in any of these cases:

- The key file is missing.
- The key file is unreadable.
- The key file is empty.
- Both `MCP_INSPECTOR_SECRET_KEY` and `MCP_INSPECTOR_SECRET_KEY_FILE` are set.

The refusal isn't silent: the Inspector gives the reason in the log and in the footer of the settings dialogs. Configuring no key at all is a different case. With a volume on `/home/node/.mcp-inspector` and no key supplied, the secrets file is written in plaintext.